Priya runs operations for a furniture importer on a Claude Team plan. Half of her staff keep the Claude desktop app open all day, while the buyers work in supplier portals inside Chrome. She wants Claude to handle web tasks for both groups and assumes she has to pick one tool for everyone.

She doesn't have to choose. On Team and Enterprise plans, the organization controls how Claude browses the web, and it can turn on the browser built into the Claude desktop app, the Claude in Chrome extension, or both. An Owner or Primary Owner switches the built-in browser with **Built-in browser** in **Organization settings > Capabilities**. Claude in Chrome has its own switch at `https://claude.ai/admin-settings/browser-extension`. With both on, the desktop group can use the app's side panel and the buyers can use the pages already open in Chrome.